An operations associate pastes a long hex string copied from a chat message, asks for an explanation, and nothing comes back. The tres-tx-story skill in the TRES Finance plugin for Claude Code, which fetches transactions by hash from the `TRES Finance MCP` server, has error handling for two such dead ends.

If the transaction is not found, the skill tells Claude to say that the hash wasn't found in TRES and to ask whether the user wants to check the hash or try a different one.

If authentication fails instead, the message is different: the user is told to check the TRES connection and re-authenticate. The skill verifies the session at the start of each run by calling `get_viewer` with no arguments, before it queries the transaction.